**Internal vs. customer when linking a cloud account to Anthropic: does the choice affect anything?**

Yes. Some access levels work only with a linked cloud account marked **Internal use** in Anthropic's Verification Portal. An account marked **Customer use** can't be used with those access levels.

The portal can ask the question for an AWS account or a Google Cloud project. **Internal use** means assistants, coding help, or data analysis for you or your team, while **Customer use** means a product or service that people outside your business use. A company with both should keep them in separate accounts. Only Anthropic support can help you change the answer afterward.